# Worked example: counting skill hooks against the Claude Code limit

Claude Code v2.1.304 or later limits the hooks that skills can register through frontmatter. The limit applies per session and per source of skills. Your project is one source, your personal skills folder is another, and every plugin is a source of its own. One source's skills may register at most 1,024 hooks, with matchers totaling at most 16,384 characters.

A matcher is the pattern that selects when a hook runs. One with several hooks beneath it counts once per hook, so the 10-character matcher `Write|Edit` with three hooks under it contributes 30 characters.

Suppose a project has two skills. The matchers in `lint-rules` add up to 16,000 characters, and those in `release-checks` add up to 500. Claude invokes `lint-rules`, then you invoke `release-checks`. The project total would reach 16,500, over 16,384, so `release-checks` runs without any of its frontmatter hooks.

To confirm this, replay the session with debug logging on:

```bash
claude --debug
```

In the Desktop app, type `/debug` first in a new local session instead. Invoke the same skills in the same order, including those Claude invoked, because both totals accumulate skill by skill. For a skill you can't type as a command, ask Claude to invoke it. Then search the debug log for `registers none of its hooks`. The matching line names the skill that went over, here `release-checks`.

The repair is fewer hooks or shorter matchers in either project skill, followed by a new session. If someone else maintains them, ask the author for that change. Until it arrives, start a new session and invoke `release-checks` before any other project skill.